The Python MCP quality checklist in Anthropic's mcp-builder skill has three items on asynchronous code. Under Implementation Quality, all network operations must use async/await. Under Code Quality, all async functions must be properly defined with `async def`, and HTTP client usage must follow async patterns with proper context managers. The guide recommends `async with` for resources that need cleanup. A tool that awaits a fetch looks like this in the guide:

```python
@mcp.tool()
async def get_user_detailed(user_id: str) -> DetailedUser:
    '''Returns Pydantic model - automatically generates schema.'''
    user = await fetch_user(user_id)
    return DetailedUser(**user)
```